**When Claude's workbook looks plainer than requested**

If frozen header rows, dropdowns, color scales or refined typography seem to be missing from an Excel workbook that Claude just built, open the file itself before judging the result. Those features, along with advanced formulas, are visible only in the real workbook. The view that leaves them out is the preview in chat, which displays basic structure and no more.